**Running out of memory while installing Claude Code on a small Linux server**

On a small VPS or cloud instance, free memory can run out while Claude Code is being installed. When that happens, the Linux kernel's out-of-memory killer, often shortened to OOM killer, terminates the `claude install` step. The terminal then shows the word `Killed`, and the install script explains what happened and finishes with exit code 137. Memory exhaustion is the usual reason for seeing `Killed` at this point in a Linux install, so free memory is the first thing to look at.